`deletion_protection = false` has to be applied on its own before a Claude Tag channel can be removed through Terraform. The Anthropic Terraform provider takes this argument's value from state and not from the configuration being planned, so the new value counts only after an apply has recorded it. First set this on the `anthropic_beta_claude_tag_slack_channel` resource and apply:

```hcl
deletion_protection = false
```

Remove the channel in a later apply. That removal includes the channel's sessions and memory and can't be undone. The Claude Tag API is in beta and restricted to Claude Enterprise organizations.